Eight QA tasks for Qase each have a named component in one Claude marketplace plugin. Branch impact goes to `analyzing-change-impact`, thin coverage to `analyzing-test-coverage`, flaky tests to `analyzing-test-flakiness` and go / no-go decisions to `assessing-release-readiness`. Matching autotests to cases is handled by `linking-test-cases`, ranking manual cases by `prioritizing-automation-candidates`, period report cards by `reporting-quality-pulse` and failed runs by `triaging-test-failures`. All eight belong to Quality Supervisor.